**Typed structured output helpers and the feature they build on**

Typed structured output helpers are SDK helpers, listed among the Claude Messages API features, that do two jobs. They build a JSON schema from a type defined in the developer's code, and they parse Claude's response into that same type. The schema is what structured outputs relies on: structured outputs is the Claude Platform feature that makes Claude's response follow a JSON schema the developer gives.